The `display` setting (Ruby: `display_`; C#, Go: `Display`) requests summaries from Claude Opus 5.6. Use it when your app shows users the model's thinking or the text that appears between tool calls. It's one of two related steps for Messages API code arriving from Claude Opus 5, 4.8, 4.7, 4.6, 4.5, 4.1, Claude Sonnet 5.5, or Claude Sonnet 5. The other step is to handle thinking blocks in every response and to budget for the tokens they use.